Zero rows match when an analyst at a construction firm joins two tables: a Slack export of site channels, and responses saved from the calls that manage Claude in Slack. The join column was `slack_channel_id`, which sounded right.

In Claude Tag API request bodies and responses, that field holds an ID issued by the API, not by Slack. `slack_channel_id` is the channel's `id` and starts with `slch_`. `slack_workspace_id` is the workspace's `id` and starts with `slws_`. Slack's own IDs always sit under `slack`, as `slack.channel_id` and `slack.workspace_id`, so those are the values to join against the export.

A third column in the firm's warehouse, with values starting `wrkspc_`, holds Claude Platform workspace IDs and is unrelated to either kind.

The meaning flips in query parameters, where the same two names take Slack's own IDs. The API is a beta for Claude Enterprise organizations only.